The material-contract-schedule skill in Anthropic's claude-for-legal corporate-legal plugin handles files in a specific way when matter workspaces are enabled in the practice-level CLAUDE.md. It loads the active matter's `matter.md` for matter-specific context and overrides, and it writes outputs to the matter folder:

```
~/.claude/plugins/config/claude-for-legal/corporate-legal/matters/<matter-slug>/
```

The skill also tells Claude never to read another matter's files unless `Cross-matter context` is `on`.